**Q: I'm adapting the Claude Cookbook's instant compaction class for a real deployment. Where does it save the conversation summary? I can't find a file on disk.**

The demo keeps the summary in memory. In the Claude Cookbook recipe "Session memory compaction," which uses the Anthropic Python SDK, the `InstantCompactingChatSession` class holds the compacted conversation, called session memory, in an instance attribute that starts out empty:

```python
self.session_memory = None
```

A background thread creates the summary once the conversation reaches the `min_tokens_to_init` threshold (7500 tokens by default) and updates it afterward. In-memory storage is a choice made for the demo. For production, the cookbook says you would write the session memory to a file such as `session_memory.md`.